An engineer in Manchester reads about Anthropic's San Francisco developer conference in mid-May 2026. She wonders whether it will come closer to home, and a teammate in Osaka asks the same about Japan.

Anthropic answered both in its May 12, 2026 recap of Code w/ Claude SF. It said it would take Code w/ Claude, its annual developer conference, to London on May 20-21 and to Tokyo on June 5-6. Both stops were still ahead when the recap was published. For people who could not attend, Anthropic said that all Day 1 keynotes and breakout sessions would be streamed live. That streaming commitment was stated for Day 1, so the two engineers planning to watch remotely would look to the first day of each city's dates.